The BigCommerce Sales & CRO - Automations.app plugin, listed in the Claude marketplace, contains ten skills. Between them, the skills cover conversion rate optimization (CRO), product pages, checkout drop-off, Multi-Storefront, coupon profitability, gamified and exit-intent popups, embedded signup forms, and email marketing. The plugin's stated purpose is auditing a BigCommerce store URL to find what is costing the store sales.